WIF with Kubernetes is an alternative way for Azure Kubernetes Service (AKS) pods to authenticate to the Claude API, where WIF stands for Workload Identity Federation. The pod presents its Kubernetes-projected service account token straight to Anthropic and skips the exchange with Microsoft Entra. The issuer you register changes to fit: Anthropic gets the AKS cluster's OpenID Connect (OIDC) issuer rather than your Entra tenant. Entra Workload Identity is the other AKS option, and it redeems the projected token at Entra first.